A museum's audio-guide team is writing its own thin HTTP wrapper for Claude. The wrapper now has to register each curator's login for a collections database, so that an agent can act for that curator. Before adding the calls, the developer checks what the requests must carry.

Registering logins this way uses vaults in Claude Managed Agents. A vault groups the credentials of one end user and is passed by ID when a session is created. Vaults are in beta, and using them requires this beta header value:

```
managed-agents-2026-04-01
```

Beta headers give access to experimental features and new model capabilities before they become part of the standard API. The requirement does not depend on the model, since vaults are in beta on every model. The wrapper should send the header with its vault and credential requests.